**Post-incident review: inflated numbers on a Managed Agents dashboard**

*Summary.* An internal dashboard fed by Claude Managed Agents webhooks reported more sessions, failures, graded results and subagents than really existed. Duplicate deliveries were ruled out early, because the handler already deduplicated on the top-level event `id`. Each error came from misreading when an event type fires.

*Finding 1: sessions.* The counter rose on `session.status_run_started`. That event accompanies every transition to `running`, so a session that went back to work several times was counted several times. The counter now tracks distinct `data.session_id` values.

*Finding 2: failures.* Two types were filed as failures. `session.status_terminated` fires when a session ends, on completion as well as on error, so successful work was mislabeled. `session.status_rescheduled` reports a transient error that the session is already retrying automatically. The handler now fetches the session and records its current state.

*Finding 3: graded results.* The outcome grader sends `session.outcome_evaluation_ended` after each iteration it finishes. The dashboard had treated each one as a final result; it now labels them as iterations.

*Finding 4: subagents.* In a multiagent session, a coordinator opens child threads for subagents. The team counted `session.thread_created` as one new subagent, but the event also fires when the session's advisor is being consulted.

*Finding 5: a row that never closed.* The primary thread's row waited for `session.thread_terminated`. That event covers child threads only, firing when a child completes its work or the thread is archived, and `session.thread_idled` is likewise limited to children. The primary thread's end arrives as `session.status_terminated`, which now closes the row.